**My Python constructor blew up the moment I enabled `file_upload`. What does a complete call look like?** *I only added the `configs` entry.*

In the Python SDK's browser toolset (beta), enabling `file_upload` without a `confirm` callable raises a configuration error. Uploads by path or document ID also need a file policy. Here is the full construction:

```python
from anthropic.tools.browser import BetaLocalFilePolicy

browser = MyBrowser(
    backend,
    configs={"file_upload": {"enabled": True}},
    confirm=make_confirm(),
    url_policy=url_policy,
    file_policy=BetaLocalFilePolicy(
        upload_roots=["/task/uploads"],
        download_dir="/task/downloads",
        expose_download_paths=False,
    ),
)
```

`MyBrowser` is your driver class, and it must implement `file_upload`. `make_confirm()` is your own function; it returns a callable that answers `True` to run a call or `False` to refuse it. `url_policy` is your check on `navigate` URLs. Keep only the task's files in `/task/uploads`. This policy protects only a browser on the same filesystem as the SDK process.